A pub quiz host generates questions on a laptop connected to a projector and wants the words to appear while Claude writes them, so the room isn't staring at a blank screen.

Streaming with the Anthropic Python SDK does this in a few lines. `client.messages.stream()` opens the response in a `with` block, and `stream.text_stream` yields the text piece by piece. This minimal version greets `claude-opus-5-6`:

```python
client = anthropic.Anthropic()

with client.messages.stream(
    model="claude-opus-5-6",
    messages=[{"role": "user", "content": "Hello"}],
    max_tokens=256,
) as stream:
    for text in stream.text_stream:
        print(text, end="", flush=True)
```

`end=""` keeps the fragments joined without extra line breaks, and `flush=True` pushes each one to the screen at once. The host then swaps `"Hello"` for the quiz prompt.